A school's IT coordinator downloads a program whose notice says it is governed by the GNU General Public License v3.0, yet the notice adds a limiting clause of its own. He asks whether the clause has to stay. THIRD_PARTY_NOTICES.md in the anthropics/skills repository reproduces this license for FFmpeg 7.0.2.

Section 7 permits six kinds of supplementary terms, concerning warranty and liability, notices and attribution, origin and marking, publicity, trademarks, and indemnification. All other non-permissive additional terms are "further restrictions" within the meaning of section 10. If his clause is one, he may remove it. A related rule covers combining code: when a license document contains a further restriction but permits relicensing or conveying under the GPL, material governed by it may be added to a covered work, provided the restriction does not survive that relicensing or conveying.